An hour before a review, a senior advisor learns that two systems give different pledged amounts for the same fund on the same date. She would like the brief finished anyway.

The alts-brief skill in Anthropic's Claude for Financial Advisors plugin makes this a stopping point. At the same as-of date, two sources must agree on commitment and called-to-date exactly and on NAV (net asset value) to rounding. Facts with no as-of date of their own, such as a lockup end or a call's due date, must agree too. Anything beyond that is a genuine conflict, and labeling both figures isn't enough. The skill tells Claude to pick neither and to ask her as a blocking question before finalizing, never as one of the "For the advisor" questions that the brief is written around. A brief written before she answers says it is a draft, with the conflict open.